The $0.82 USD session in Anthropic's August 24, 2026 triage-agent test on Claude Sonnet 5 is an outlier within the mid-session arm, the group that switched effort and added a tool partway through. After compaction had summarized the conversation, the model mis-called the search tool and received empty results, so the session ran cheap. It remains in the reported average of $0.95 USD per session. Leaving it out raises that average to $0.98 USD.